**Q: Usage credits for Claude: prepaid or billed afterward?**

It depends on the plan. Usage credits pay for work in Claude, Claude Cowork and Claude Code after a member reaches the usage limit included with their seat, and the two eligible plan types handle payment differently.

On a Team plan, payment comes first: Owners pre-purchase usage credits and use spend limits to control how they're consumed.

On a seat-based Enterprise plan, payment comes afterward: the organization is billed at the end of each month for the usage that actually occurred during that billing period.

In both cases the usage is priced at standard API rates.